**Q: A colleague told me to always pick heap memory for raw data when initializing the Zoom Video SDK on Windows. Is that real advice or just habit?**

A: Your colleague is right. The Zoom plugin's video-sdk/windows skill says to always use heap mode for raw data memory in the Zoom Video SDK for Windows, because stack mode can cause issues with large video frames. The setting exists separately for video, share and audio raw data, and all three fields of the initialization parameters should get the heap value:

```cpp
init_params.videoRawDataMemoryMode = ZoomVideoSDKRawDataMemoryModeHeap;
init_params.shareRawDataMemoryMode = ZoomVideoSDKRawDataMemoryModeHeap;
init_params.audioRawDataMemoryMode = ZoomVideoSDKRawDataMemoryModeHeap;
```

Here `init_params` is the `ZoomVideoSDKInitParams` object that you pass to `initialize()`.